A graduate student in education has an improvement in mind for `k12-lesson-prep`, one of the skills included with Claude for Teachers, and wants to propose it formally so that it can be merged.

The route is a pull request, a proposed change submitted on GitHub, to anthropics/k12-teacher-skills. The repository's CONTRIBUTING.md lays out the order of work:

1. Fork the repository and create a branch from `main`.
2. Make the changes.
3. Add or update tests as appropriate.
4. Update documentation if the change affects public APIs or user-facing behavior.
5. Run the test suite and confirm that all tests pass.
6. Open a pull request with a clear description of the change and its motivation.

The documentation step is conditional. If the student's edit alters what a teacher sees when using the skill, that is user-facing behavior, and the documentation needs updating too.